**Q: If I set up the automatic review workflow for Claude Code Action, it reviews every single pull request, including ones from forks. Right?**

Not by default. The automatic PR code review solution in the Claude Code Action solutions guide (`docs/solutions.md` in anthropics/claude-code-action) is meant for reviewing every pull request opened or updated in your repository, but it carries an exception at the top: the action skips pull requests from forks unless `allow_fork_prs` is `true`. With that setting left alone, a pull request that comes from a fork gets no review from Claude, even though the workflow triggers on `pull_request` events. The guide's external-contributor solution tells readers to consult the action's security documentation before allowing fork pull requests.